**Budget field names by SDK language**

`max_list_cost` (the spend cap), `list_cost` (the reported spend at public list rates) and `stop_reason` (why a session or thread went idle) are spelled differently across the SDKs for Claude Managed Agents (beta). Java and PHP call them `maxListCost`, `listCost` and `stopReason`. C# and Go call them `MaxListCost`, `ListCost` and `StopReason`. Those last two languages also capitalize the shorter names, giving `Budget`, `Type`, `Amount` and `Currency`.